The search step of `tfcompat`, the breaking-change tool in anthropics/terraform-provider-anthropic, builds the configurations to be tested. It proposes configurations from the schema of OLD, the baseline checkout, and keeps the ones OLD accepts. The search goes on until every path is set in one configuration and every optional path is absent from one. Values come from three places: attribute descriptions (quoted literals, numbers, `Available values`, file paths), OLD's error messages, and edge-case probes.